# Decision guide: fetch failure or signature mismatch at MCP Registry login

A failed `mcp-publisher login dns` or `mcp-publisher login http` against the official MCP Registry (in preview) calls for two checks before you change keys or retry. Inspect the published proof record (the `v=MCPv1; k=...; p=...` line in your TXT record or in `/.well-known/mcp-registry-auth`), and read the Registry's detailed error. A fetch failure and a signature mismatch have different causes.

**The error describes a fetch.** With HTTP login, `token exchange failed with status 401` appears when the Registry cannot use your endpoint, even if all other clients get the file. The Registry's own failure is included, such as `HTTP 403: failed to fetch key from ...`, `HTTP 301: failed to fetch key from ...` or `dial tcp <ip>:443: i/o timeout`. Work on how the endpoint is served and reached.

**The error lists key fingerprints.** On a signature mismatch, the Registry reports fingerprints of the published keys it tried. Set them beside the key you meant to publish. That comparison helps expose a stale record, or a private key that does not pair with the published public key.

**The published text may be wrong.** Every login run prints an `Expected proof record:` line. The published algorithm (`k=`) and public key (`p=`) must match it. If you rotated a key, rerun the login first so that the line shows the newly derived public key.

**The HTTP body looks slightly off.** A trailing newline or surrounding whitespace is trimmed and is not the cause of a mismatch. An HTML error page served with `200 OK` fails, the body is limited to 4096 bytes, and the public-key data should never be edited or wrapped.